`claude-sonnet-5` is the single model that a `claude-sonnet-5-5` request can list as its fallback after a refusal. For `claude-sonnet-5-6` there are two permitted names, `claude-sonnet-5-5` and `claude-sonnet-5`. These limits belong to the array form of server-side refusal fallback (beta; documented only for the Claude API and Claude Models on Google Cloud, Anthropic managed). A `claude-sonnet-5-6` request on `client.Beta.Messages` in the Anthropic C# SDK could list both:

```csharp
Betas = ["server-side-fallback-2026-07-01"],
Fallbacks = new([new("claude-sonnet-5-5"), new("claude-sonnet-5")]),
```